A connector (MCP server) share on a Claude artifact may stop working with no revocation logged in the Compliance API feed: for example, the artifact is deleted, an administrator turns Live sharing off, or the sharing member removes the connector, has their account removed, no longer has direct access, or has not opened the artifact for a long time. When a share is actually revoked, the actor is the person who did it, or the system if the member turned out to have view access only. GET `/v1/compliance/activities` lists that case as `claude_artifact_connector_share_revoked`.